**Q: Did going with Amazon Bedrock change anything practical for Kai's team while they were still comparing models?**

It changed where their time went. Kai, the cybersecurity startup that accesses Claude through Amazon Bedrock, already had identity, access control, and logging patterns in place. The team could therefore spend its evaluation testing model quality against real workflows rather than working on procurement and security setup. Vendor consolidation mattered as well, according to Kai co-founder and CTO Damiano Bolzoni. "Using fewer vendors means leaner infrastructure and tighter control over how customer data is handled," he said in the Kai case study on claude.com.